When an auditor at a Claude Enterprise organization asks what took place in a user's Claude Code or Cowork session, the work has two parts: list the sessions run in Claude apps and agents, then fetch the transcript of the one in question. Both parts take a Compliance Access Key with the relevant scope. The listing and the transcripts come from the session endpoints of the Compliance API.